# Decision guide: where should Claude Tag skills live?

Claude Tag skills (instructions that teach Claude a tool or process) are packaged in plugins and can reach an organization through a synced GitHub repository or through uploads.

**Choose a skills repository when Claude should improve its own skills.** With the skills in a git repository that has auto-sync on, and with write access granted, Claude can turn what it learns in channels into pull requests. A person reviews each one, and the merged update reaches every channel.

**Choose a repository when changes need history and review, or when several bundles share skills.** Every edit goes through version control and code review. Skills can be attached to multiple bundles, which admins manage under **Claude's access**, without being uploaded again.

**Individual upload needs no repository.** The console accepts skills one at a time, which avoids the repository setup along with the benefits listed above.

**Check size before reusing an existing repository.** Registering a repository as a plugin marketplace downloads all of it as one archive by default, and the same download happens on every subsequent sync. The ceiling is 512 MiB.

| Situation | Outcome |
| :- | :- |
| Archive is 512 MiB or smaller | Within the size limit |
| Large monorepo over the limit, small plugins | Rejected |

When the archive is over the limit as you click **Create**, the dialog says the repository can't be used as a plugin marketplace, and a message starting with `Download too large` appears below. Two routes remain: place the plugins in a smaller repository dedicated to them, or upload the plugin as a zip file instead.